A university lecturer, Dr. Okafor, is preparing a class on what makes self-directed AI software harder to secure than an ordinary program. He wants a short list that fits on one slide.

He finds one in Anthropic's guide "Zero Trust for AI Agents", which covers agentic systems, meaning AI that runs multi-step operations with varying degrees of autonomy. Among the considerations it raises are five traits:

1. Agents execute operations without human initiation or approval at each step.
2. Tool access connects them to APIs, databases, file systems and external services.
3. Making decisions requires them to interpret instructions and choose how to reach goals.
4. Context persistence lets them keep memory across sessions.
5. Multi-agent coordination lets them communicate with other agents.

The guide pairs each trait with a security concern, so Dr. Okafor can give every item its own discussion.